**A Claude plan aimed at business productivity**

Businesses that wanted to get more done by collaborating with Claude were pointed to a particular offering when Anthropic explained the changes to its Consumer Terms of Service that took effect on May 1, 2024. Anthropic's support article called the offering new at that time, and its name was the Team plan.